**Worked example: sorting archived Claude Code safety events**

An administrator holds `claude_code.safety_event` records exported over OpenTelemetry by Claude Code v2.1.307 through v2.1.311, the only versions that sent them (v2.1.312 and later don't). The first record's attributes include:

```json
{
  "event.name": "safety_event",
  "category": "managed_policy",
  "decision": "reject",
  "decision_source": "config",
  "rule_source": "policySettings",
  "tool_name": "Bash",
  "sandbox_violation_count": "0"
}
```

The category says a deny or ask rule from managed settings was involved, and `rule_source` supplies the detail. Had the rule lived outside managed settings, the category would read `"permission_rule"`, with the same detail attribute.

Record two has `"user_rejected"`. Either someone declined or dismissed a prompt that only a hook required or that had no category (no `category` value names its check), or a `canUseTool` callback or `--permission-prompt-tool` tool denied such a prompt. The administrator reads `decision_source` to see who or what decided.

Records three and four come from auto mode. `"auto_mode_block"` means the classifier blocked the call, with `classifier_category` as detail when `OTEL_LOG_TOOL_DETAILS=1` was set. `"auto_mode_no_verdict"` means no usable classifier verdict existed, such as after a failed request, so `reason_code` is the place to look.

Record five, `"sandbox_network"`, differs because the call ran and the sandbox's network proxy refused a connection or request. A `"sandbox_other"` record would mean the same, except that no refused target reads as a host name or IP address.

To total the proxy refusals, the administrator ignores `category` and keeps every record whose `sandbox_violation_count` is present and isn't `"0"`. The first record drops out under that filter.